Tunnel OAuth configuration and split metadata are the two ways to point Claude at an authorization server through a Claude Enterprise MCP tunnel. The first stores the endpoint URLs in a connector setting. The second edits the metadata documents of the authorization server and the MCP server. Both are verified the same way: open your own connector settings in claude.ai and connect the MCP server's connector. Do this on a device that can reach the authorization endpoint, the sign-in URL that the browser opens.